The (+) button in Claude's chat bar lets a user browse through their files and upload one to the conversation. For a campaign analysis, it is one way to give Claude performance data such as an XLSX spreadsheet. Dragging and dropping files into the chat box area is the alternative. Any data relating to campaign performance is worth uploading, since it is the required context for the analysis.